Marta maintains a Linux desktop application that dispatchers at a courier company already use all day. Her manager wants live video calls to appear inside that same program, without a separate tool, and she is wondering which guidance fits her case.

The Zoom plugin for Claude, kept at `partner-built/zoom-plugin` in the `anthropics/knowledge-work-plugins` GitHub repository, has an example for this in its video-sdk skill. It is titled "Qt/GTK Integration (Linux)" and lives at `skills/video-sdk/linux/examples/qt-gtk-integration.md` inside the plugin. The example states its own condition: "Use this pattern when you are embedding the Linux SDK into an existing native desktop UI."

That matches Marta's project. Her app is native, it already has an interface, and it runs on Linux, so the Qt/GTK pattern describes how she should embed the Zoom Video SDK for Linux into it.